Each upgrade of self-hosted Claude Managed Agents on Docker Compose involves extra work if the server trusts your own certificate authority through a mounted file. Before starting the new stack, copy the certificate file and make the same `docker-compose.yml` changes again. Those changes are uncommenting the mount to `/etc/cma-server/ca.pem` and, where the `cma-server` service defines a `volumes:` list of its own, adding the mount to that list. The file to copy is `ca.pem`.